**How many paths and diffs a hook gets after a Bash command**

Claude Code caps the Bash change data that it gives a `PostToolUse` hook at 5 diffs and 200 paths. The diffs, meant for display, go in `files`; entries have `filePath` and `hunks`, and added or removed files are marked with `created` or `deleted` set to `true`. Changed files left without a diff are counted in `moreFiles`. Absolute paths go in `changedFiles`, which appears whenever a diff exists or that count exceeds zero. All three belong to `tool_response.bashEditDiff`, a best-effort public beta from v2.1.269.